**Q: Candidate is up three points over a baseline scored on a different day. Keep it? (Claude app, fixed eval.)**

Not on that evidence. Identical code commonly drifts by a few points between measurement days, so your gain could be drift. Whenever time or an environment change separates the baseline from a hill-climbing round, score a no-change control, meaning the app without the candidate edit, alongside the candidate. Gate the keep decision against that control and ignore the stale baseline number. One trap: if a stochastic build sits between the lever you are changing and the score, such as a generated artifact, the control has to re-run the build too. Re-running only the scorer is not enough.